**What "your account" means for Claude thinking blocks**

Your account, for account-bound thinking blocks, is defined by where you call Claude. On the Claude API, Claude Platform on AWS, Claude Models on Google Cloud (Anthropic managed), and Microsoft Foundry, it is your organization. On Amazon Bedrock it is your AWS account, and on Claude Models on Google Cloud (Google managed) it is your Google Cloud project. Blocks from Claude Fable 5.2, Mythos 5.2, Opus 5.6, Sonnet 5.6, Sonnet 5.5, and Haiku 5.5 work only in the account that produced them or a linked one.